Asked to describe his ideal client, Ravi, who runs a two-person print shop, never knows what to say. He does have years of invoices showing who has bought from him.

Step 2 of the grow-pipeline skill, part of Anthropic's Small Business plugin, starts from records like those. It triggers the `lead-finder` skill, which derives the ideal customer profile from who actually pays and never asks for it in the abstract. The inputs are the real customer base from QuickBooks, HubSpot or an uploaded CSV, plus the market read from Step 1.

What Ravi receives is 40 to 60 ranked companies. Each has a named person, a reason to call, and a fit-signal-reachability score. Any contact that was inferred is marked as inferred.